**The Admin role requirement when starting from AWS**

Signing in to the Claude Console from AWS with the **Admin** role is the first step toward accepting the **Platform Zero Data Retention terms** if your user profiles are created by an organization on Claude Platform on AWS. Read about separating eligible traffic beforehand, since premature acceptance can hand zero data retention (ZDR) to customers who don't qualify. From the Console, visit https://platform.claude.com/settings/grants, the Grants or Programs page, where the control to click is **Open Verification Portal**.